**Kahoot! plugin (Claude marketplace)**

Kahoot! is a plugin listed in the Claude marketplace under the tagline "Create kahoots instantly". According to its listing, the plugin transforms any topic, document, or link into a live, interactive learning session in seconds. A kahoot, the thing the tagline refers to, is the activity that results: the listing describes it as a ready-to-play multiple-choice activity that AI generates automatically.